**Passing a server its own flags through the MCP Inspector (web or TUI)**

Some MCP servers take command-line options whose names clash with the MCP Inspector's. A server that expects `--config` is one case, because the Inspector claims that name for its read-only-session flag and would consume it. In the web client (the launcher's default) and the TUI client, the fix is to place the server's options after a standalone `--`:

```bash
mcp-inspector node build/index.js -- --config /etc/myserver.conf --verbose
```

Both `--config` and `--verbose` now reach the server process as its arguments. This ordering holds for web and TUI only, since the CLI client reverses it.